The terminal stops and asks for a passphrase. A developer at a tile importer, testing new certificate files for Claude's link to the shipment tracker, types it in, sees a match, and wonders if that counts.

It doesn't. For your own server certificate on a Claude Enterprise MCP tunnel, the key comparison runs with OpenSSL 3 where `tls.crt` and `tls.key` are kept:

```bash
[ "$(openssl x509 -in tls.crt -noout -pubkey)" = "$(openssl pkey -in tls.key -pubout)" ] && echo "key matches"
```

It passes only when it prints `key matches` with no passphrase prompt. A prompt is a failure, and so is a missing `key matches` line.

The key is one of three required results, beside trust and hostnames. If any is missing, compare both certificates, the certificate authority's (CA) and the server's, with the certificate requirements, and issue a server certificate that passes.